**When the reply is a request for San Francisco's weather**

A user asks about the weather, and the Claude Messages API response names a tool and its arguments. Claude is asking your application to run one of the client tools that you defined. The arguments arrive as an object in `input`, the chosen tool is in `name`, and the value that tells this call apart from others is in `id`. The block holding them has the type `tool_use`, there can be several in `content`, and the response's `stop_reason` is `tool_use` as well.

```json
{
  "role": "assistant",
  "content": [
    {
      "type": "tool_use",
      "id": "toolu_01A09q90qw90lq917835lq9",
      "name": "get_weather",
      "input": { "location": "San Francisco, CA" }
    }
  ]
}
```